**Asked by a CLI author:** I'd like to print "Reconcile the findings" when a stage starts, but the event has no name field. Where's the label?

**Answer:** The label comes earlier. In Claude Managed Agents (beta), `workflow_run.created` lists a workflow run's stages in `phases`, each with an `id` and a `name`. `workflow_run.phase_started` identifies its phase by `workflow_run_phase_id`. Store names under the pair of run ID and phase ID, then look them up, as in this Python:

```python
phase_names: dict[tuple[str, str], str] = {}

for event in stream:
    match event.type:
        case "workflow_run.created":
            for phase in event.phases:
                phase_names[event.workflow_run_id, phase.id] = phase.name
        case "workflow_run.phase_started":
            phase_id = event.workflow_run_phase_id
            key = (event.workflow_run_id, phase_id)
            print(f"  Phase: {phase_names.get(key, phase_id)}")
```

Keep the fallback to the raw ID. The API doesn't guarantee that `workflow_run_phase_id` matches an `id` in `phases`.